**A hypothetical review: how held-out content reached the session proposing changes**

*Setting.* Imagine an eval hillclimb in the Claude API eval workflow. One session proposes a change each round, and a held-out test split measures each variant. That session must not see held-out content, and nothing that a results page shows about a test case may feed the next change.

*What went right.* The session reads no transcripts itself, so it generated its custom results page, an HTML file separate from `report.html`, with a script.

*What went wrong.* The script placed the grader's reasoning beside every grade without checking the split. The session then opened the page to confirm that it rendered, and in doing so it read the judge's explanations for test cases.

*Why the script did not protect it.* A script is no shield. Anything that it embeds is read by whoever opens the page to check it, and here that reader was the same session that writes the next change.

*Corrections.*

- For test-split cases, the page links to the transcript, artifact or judge explanation. It neither quotes nor embeds them, and the proposing session leaves those links unopened.
- Grades on other cases keep the grader's reasoning and what the case expects beside them.
- Expected answers come off the page altogether if the app under test can read the flow directory, which is where the page is written.
- Lines from a transcript appear only when `change.md`, the round's description of its change, already quotes them.

*Check for future builds.* The split, recorded in `_state.json`, is consulted by the script before any explanation or artifact is written into the HTML.